An agent, in Claude Managed Agents (beta), is the combination of a model, a system prompt, tools, MCP servers and skills. A session is a different thing: it is a running instance of that agent within an environment, the configuration for where sessions run. The session performs a specific task and generates outputs. For example, a coding assistant's model and system prompt belong to the agent, while the run that carries out one coding task is a session.